**Q: Experienced user, two permission questions. When do Claude Code's background agents ask for tool access? And is `Bash(*)` a valid rule, or must I write plain `Bash`?**

A: Both behaviors changed in Claude Code 2.1.20, released on January 27, 2026. Background agents were changed to prompt for tool permissions before launching, so the request came up front. For the rule syntax, that version changed permission rules like `Bash(*)` to be accepted and treated as equivalent to `Bash`. These two rules therefore mean the same thing on 2.1.20 or later:

```
Bash
Bash(*)
```